**Compose says `required variable CMA_PG_USER is missing a value` in my self-hosted Claude Managed Agents upgrade. Easy, I'll type that variable into `.env` myself?**

Please don't, unless an error from `keep-names.sh` asks you to. With only `CMA_PG_USER` set, or with a wrong volume name, the stack starts with an empty database. The same caution applies to adding any other database or volume name by hand during an upgrade.

The message appears because `.env` lacks your database and volume names, and Docker Compose stops without them. Recording those names is the job of `keep-names.sh`, so the fix is to run that script again and use the `.env` that results.